Extension interoperability reports, which the Model Context Protocol (MCP) Authorization Interest Group takes in, give the results of pairing independent implementations of the ext-auth extensions end to end. The extensions live at github.com/modelcontextprotocol/ext-auth. One example pairing runs an identity provider (IdP), a client, and an authorization server through the ID-JAG exchange of Enterprise-Managed Authorization. The reports include IdP capability gaps, workarounds, and input for conformance scenarios.